**Q: No artifact tools in my session. Where does Claude for Manufacturing put the open work?**

It goes into local files, and the same applies when a call to the artifact tools is refused. The skills write the open-work blocks (`## Dashboards`, `## Open inquiries` and `## Sourcing events`) to `CLAUDE.local.md` at the workspace root in Claude Code. The files, such as intake forms and bid records, go to `plant-setup/open-work/` beside the task. The skill says once that these last only as long as that folder.

If the workspace is a git repository and `CLAUDE.local.md` is not ignored, the skill adds it to `.gitignore` and says so. The data never goes in the export folder, a shared or synced folder, or a file that a repository commits.